Last week, the sole lawyer at a restaurant group hurried through preparing a separation letter for a departing manager and declined the questions about leverage, tone and privilege. Now she wants the letter drafted and wonders what her shortcut will cost.

In Anthropic's claude-for-legal litigation-legal plugin, those questions form the strategic block of the `/demand-intake` skill, and the demand-draft skill honors a decision to skip them. Three things still happen. Its pre-draft gate runs regardless. The `/demand-draft` command asks a second time whether she wants to complete the strategic block before drafting. And any parts of the letter that depend on strategic-block answers carry this marker:

```
[SME VERIFY: leverage/tone/privilege not captured in intake]
```

She can accept the second prompt and answer the questions, or continue and receive a draft in which those markers show where the missing answers matter.